**Same tool call, different way to reach the result (MCP tasks)**

Sending `tools/call` with task metadata runs exactly the operation that it would run without any, under the experimental tasks design in the Model Context Protocol's `2025-11-25` specification. The metadata supplies an alternative mechanism for accessing the result and nothing more. Retrieval and retention of the result are the only things influenced, by way of the task ID and the `keepAlive` duration. SEP-1686 (Tasks, 2025-10-20) describes this as task information being orthogonal to request semantics; the proposal is preserved for history, and the current specification takes precedence.